A language school places new students into class levels by applying a points rule to their intake test. Its developer trims stray sentences from each Claude Sonnet 5.5 reply with string tricks so that the enrollment database receives clean JSON.

Structured outputs on the Claude API replace those tricks, and they are the way to request JSON wherever they're available. The response text is JSON that matches the school's schema, so nothing has to be parsed out of prose.

One trade-off comes with them. Because the text holds only the JSON, Claude Sonnet 5.5 can work out a placement only in its thinking, and it can be less accurate on multi-step tasks when it skips thinking. To keep accuracy high, use adaptive thinking, under which the model can think before replying, and end the system prompt with:

```text
Think the problem through before you answer.
```